**What fields should I map for the SSO routing event in the Claude Compliance API?**

The `org_domain_sso_routing_updated` activity from `GET /v1/compliance/activities` has three fields of its own. `domain` is a string naming the verified domain whose routing changed. `idp_connection_ids` is an optional array of the identity provider connections the domain routes to afterward, and `previous_idp_connection_ids` is an optional array of those it routed to before.

Both arrays hold IDs such as "idpc_01Ab...", ordered by when each connection was added to the domain. An empty `idp_connection_ids` means the domain now routes to none; an empty `previous_idp_connection_ids` means it routed to none earlier. Identical lists indicate a save that changed nothing. Map `type`, `actor`, `id`, `created_at`, `organization_id` and `organization_uuid` as well.